**What Does the Handler Return? A Guide to Each Outcome**

The sample tool `example_search_users` comes from the Node/TypeScript MCP Server Implementation Guide in the mcp-builder skill of Anthropic's anthropics/skills repository, a guide for projects already depending on v1 of `@modelcontextprotocol/sdk`. Its handler gives a different reply depending on how the search goes.

**If something fails,** the handler does not throw. All of its logic sits in a try/catch, and the catch block passes the error to a helper and returns the result as text:

```typescript
} catch (error) {
  return {
    content: [{ type: "text", text: handleApiError(error) }]
  };
}
```

**If nothing matches,** the reply is a plain text message built as `No users found matching '${params.query}'`.

**If users are found,** the handler assembles an `output` object with `total`, `count`, `offset`, the `users` list and `has_more`, then checks two more things.

- *Do results remain?* `has_more` is `total > params.offset + users.length`. When that holds, `next_offset` is added with the value `params.offset + users.length`; otherwise the field is absent.
- *Which format was requested?* Markdown produces a heading, a line stating how many users were found and how many are shown, and one section per user titled with the name and the ID in parentheses. JSON produces `JSON.stringify(output, null, 2)`.

The tool's `description` tells callers about these outcomes in advance. Its Error Handling part lists "Error: Rate limit exceeded" for too many requests (429 status) and "No users found matching '<query>'" for an empty search. Its Returns part documents the JSON schema with commented fields. The description also states what the tool does and does not do, explains each parameter under Args, and gives "Use when" and "Don't use when" cases under Examples, the latter naming `example_create_user` as the tool for creating a user.